**Q: We use Claude alongside models from other providers. My understanding is that Claude's trace data can sit in the same dashboards as theirs. Have I got that right?**

You have. Claude traces on the Claude Platform follow the OpenTelemetry GenAI semantic conventions, and for that reason data from Claude and data from other providers works in the same tools and dashboards. These are the OpenTelemetry traces from Claude Managed Agents, the Messages API, and Anthropic SDKs that Anthropic announced on October 14, 2026, in public beta at that date.